Priya builds a Ruby tutoring bot and wants a condensed history at the edges of a session: sometimes before the first request, when she loads a long transcript, and sometimes after the final answer.

Both work with `#compact_before_next_turn` in the Anthropic Ruby SDK's beta tool runner, created with `betas: ["compact-2026-09-04"]`. Compaction replaces the messages with a summary. Called before the first request, the method makes the compaction the first request, unless a turn is paused. Called on the last turn, it makes the runner compact and then stop.

Manual stepping needs one extra call. `#next_message` only returns the last message once the run has finished, so to compact after that message she schedules the compaction and steps again:

```ruby
runner.compact_before_next_turn
compaction = runner.next_message
```

The second line returns the compaction response.